**To save time, I copied `.credentials.json` from my laptop to my dev server so both would be signed in to Claude Code. That's fine, right? I do keep getting `Login expired`, though.**

The copy is the first thing to address. When `Login expired` keeps coming back, you should check what else is using your saved login, and a login copied to a second machine, such as that `.credentials.json` file, is one of the cases to look for.

Run `/login` in Claude Code on each machine, meaning once on the laptop and once on the server, and don't copy the saved login again. If the server has no browser, press `c` at the login prompt to copy the URL, sign in locally, and paste back the code.